`name` is the required string in every entry of the `only.tools` and `except.tools` lists under `web_fetch.url_sources.client_tool_results`. These lists belong to the Anthropic Terraform provider's `anthropic_beta_bedrock_agent` resource, a Managed Agents agent on Amazon Bedrock, and they pick the custom tools whose results do or do not contribute URLs for `web_fetch`. The value is the name of the tool. It is compared exactly, so upper and lower case letters are different. Here `lookup_docs` is a placeholder.

```terraform
client_tool_results = {
  only = { tools = [{ name = "lookup_docs" }] }
}
```